**Q: I keep seeing "Tella" in the Claude marketplace. What is it, and what kind of videos is it for?**

Tella is a tool for recording videos and sharing them. The kinds it names are screen recordings, demos, tutorials and talking-head videos. Its listing in the Claude marketplace calls it "the easiest way to record and share great-looking videos," which is the listing's own claim about the product.

The item in the marketplace is the Tella connector. It brings a user's Tella video library into Claude, so those recordings can be edited, polished and published by chatting with Claude.